The working directory of a sandbox is where an agent stores its files in self-hosted Claude Managed Agents. Its path on Kubernetes and Docker Compose is `/workspace`. There is no API that serves this directory. For that reason, the method for getting files in and out is determined by whatever runs your sandboxes, such as Kubernetes, Docker Compose, a worker that you start, or a per-session container that you start.